Corporate development teams looking at a possible acquisition want to understand the target's investment in intellectual property. Research and development spending is the figure that speaks to this, so it is treated as especially important and is requested together with the other income statement, cash flow and debt figures. The query that asks for R&D expense is the financials query in the Corp Dev version of the S&P Global plugin's tear-sheet skill.